The Model Context Protocol (MCP) Interceptors Working Group, which is defining interceptors that validate and transform agent context, excludes two infrastructure areas from its scope. One is any change to the transport-layer wire format or session model, because the Transports WG (Working Group) owns those. The other is general-purpose middleware or proxy infrastructure that goes beyond what the MCP protocol requires.